The standard tier is the default service tier for all Claude API requests. A service tier determines how the API prioritizes a request, and at standard tier a request is prioritized alongside all other requests, with best-effort availability. It is one of three tiers, next to Priority Tier and Batch, within the legacy service tiers feature.